`readOnlyHint` is an MCP tool annotation, meaning a value that helps clients understand a tool's behavior. Its type is boolean and its default is false. The MCP Server Best Practices reference in Anthropic's mcp-builder skill describes it as "Tool does not modify its environment". Like every tool annotation, `readOnlyHint` is a hint and not a security guarantee, and clients should not base security-critical decisions solely on it.